Ingrid, a backend engineer at a logistics company, has a folder holding her team's routing guidance for Claude: one main instruction file, a few notes and two scripts. She has begun writing a loop that walks the folder, opens each file and assembles a list for upload.

The Anthropic Python SDK already has a helper for supplying a custom skill's directory of files. It is called `files_from_dir` and is imported from `anthropic.lib`, while the client class comes from the top-level `anthropic` package. A custom skill is a directory of instructions and optional extras that teaches Claude an organization's workflow. Ingrid passes the directory path to the helper when she creates the skill:

```python
import os
from anthropic import Anthropic
from anthropic.lib import files_from_dir

client = Anthropic(api_key=os.getenv("ANTHROPIC_API_KEY"))
skill = client.skills.create(
    display_name="Routing Guidance",
    files=files_from_dir("path/to/skill")
)
```

In SDK 2.x, `client.skills` works without a beta header.